Seven views go with the DevExpress WinForms `GridControl`: `GridView`, `BandedGridView`, `AdvBandedGridView`, `CardView`, `LayoutView`, `TileView` and `WinExplorerView`. Hierarchical data is handled by another control, the `TreeList`. DevExpress's Dx Winforms plugin in the Claude marketplace treats the grid, its seven views and the tree list within a single skill, which is named `devexpress-winforms-data-grid`.